**If `tool_addition` carries only a name, how does the API know the tool's schema?**

*Reading about the mid-conversation tool changes beta for Claude Opus 5.5, I saw `{"type": "tool_reference", "name": "get_forecast"}` with no schema anywhere.*

The schema comes from `tools[]`. A reference is a pointer, so the Claude API requires the tool it names to be declared there already. If the tool should be hidden at first, its entry includes `"defer_loading": True` (Python syntax). A deferred tool is known to the request but isn't loaded into the model's context until a `tool_addition` surfaces it.

References work under both beta headers, `inline-tools-2026-09-15` and `mid-conversation-tool-changes-2026-07-01`. Only `inline-tools-2026-09-15` also lets an addition carry a full definition, and Bedrock Mantle and Vertex offer just the by-reference header.